The notify-templates skill, part of the StockPilot inventory-agent workshop in anthropics/cwc-workshops, opens with a rule about what a notification is: "Notifications are template fills, not creative writing." It follows with a bolded instruction, "Do not spawn a subagent for this." Claude is told to fill each template's slots from data it already has and then append the finished message to the outbox, the file where outgoing notifications are written.